**`CLAUDE_CODE_RETRY_WATCHDOG` and retry changes in Claude Code 2.1.199**

`CLAUDE_CODE_RETRY_WATCHDOG` gained two effects in Claude Code 2.1.199. It raises the default retry count for non-capacity transient errors to 300, and it lifts the cap of 15 that applies to `CLAUDE_CODE_MAX_RETRIES`. The same version added automatic retries with backoff for transient server rate-limit errors, meaning 429s that are unrelated to the user's usage limit. That retry applies to subscribers and replaces the earlier outcome, in which the turn failed.